To format code in the Anthropic SDK for C#, or to run lint checks on it, a contributor uses scripts kept in the `scripts` directory of the anthropics/anthropic-sdk-csharp repository on GitHub. The contributor guide lists one command per job, with formatting shown before linting:

```sh
$ ./scripts/format
$ ./scripts/lint
```

Formatting is handled by `./scripts/format`, while linting belongs to `./scripts/lint`.